The owner of a home-renovation business talks to most prospects by phone and text message, and her office line runs on RingCentral. Before adding anything to Claude, she wants to be sure that her phone provider is supported.

It is. The Zapier for Sales plugin on the Claude marketplace handles calls and texts through Zapier with four services: Quo, Twilio, RingCentral and Aircall. Zapier is the link between the plugin and the phone service. RingCentral is one of the four, so she can keep the line she already has. A business whose calls and texts go through Quo, Twilio or Aircall would find its provider named for the same purpose in the Zapier for Sales listing.